Failing grants are the consequence when a self-hosted Claude Managed Agents deployment starts sending a value that its Keycloak realm wasn't updated for. The values that matter are `sub`, stored as **User ID** in each user's identity provider link, and `platform`, limited by the client profile. For that reason the operator should tell the Keycloak administrator ahead of an upgrade. Edits to roles are a separate case, and they call for another run of the role removal test.